**I got assigned a ticket titled "`model_binding_mismatch` in prod" and planned to audit our transcript storage first. Good start?**

Storage is the wrong first stop. In Claude's preserved thinking, `model_binding_mismatch` comes from the model check: a request went to a model that cannot read the thinking blocks already in the conversation. Nothing in the history has to be edited for that to occur.

Audit the places that decide the request's `model` value. Look for logic that picks a model ID turn by turn, for fallback handlers that swap in another model when the primary is unavailable, and for router code. When you write up the ticket, classify the finding as reasoning lost by routing, since the remedy is a routing decision and not a repair to how messages are saved.